A teacher named Ravi built a practice environment in which students ask an agent to modify a sample project. Between attempts he wants a "start over" action, and he isn't sure which of the restore points to keep.

File checkpointing in the Claude Agent SDK treats each prompt that starts a turn as a checkpoint, identified by its user message's UUID. For most uses, including Ravi's, the one to capture is the first user message's `message.uuid`. Passing it to `rewind_files()` (Python) or `rewindFiles()` (TypeScript) restores the tracked files, meaning those modified through Write, Edit, or NotebookEdit, to their original state.

If he later wants students to step back to the middle of an exercise, he can store several checkpoint UUIDs and rewind to an intermediate state. Both approaches need checkpointing enabled and the `replay-user-messages` extra argument set.